**Runbook review: leak response for research preview MCP tunnels in Claude Enterprise**

These comments correct a draft incident runbook for MCP tunnels, which carry requests to an organization's MCP servers.

**Draft:** "If the tunnel has a Beta badge, use the beta procedure."
**Comment:** For a research preview tunnel, the banner or token on the page selects the procedure, and the **Beta** badge doesn't. A page with "Use connect tokens for this tunnel" or a **Beta token** has a response of its own.

**Draft:** "Pick the single case that matches best."
**Comment:** That response has three cases: an exposed Beta token; an exposed Tunnels API key, cluster, host, or Owner's account; and anything else. Follow all that apply.

**Draft:** "If a host could be exposed, replace its token and close the incident."
**Comment:** For a host, a cluster, or an Owner's account, an Owner first revokes the active Tunnels API keys. The response for a compromised MCP tunnel follows, and checking each tunnel is part of it.

**Draft:** "Traffic to the attacker stops the moment a connect token is revoked."
**Comment:** A connect token is what a cluster or host uses to connect the tunnel. Revoking it blocks new connections only. Existing ones take up to about 5 minutes to end, and up to 1 hour while Anthropic's token check is down.

**Draft:** "Assume the attacker read every request in that window."
**Comment:** The holder can take requests until those connections end, so some requests can fail. Reading them isn't possible with the token alone.